**How do I track Claude projects being made, shelved or removed across our org?**

Use the three project lifecycle types in the Claude Compliance API activity feed. `claude_project_created` records a new project, `claude_project_archived` records one being archived, and `claude_project_deleted` records a deletion. Archiving and deleting are separate types, so ask for both if you care about either way of retiring a project.

All three include `claude_project_id`, a string holding the project's tagged ID, such as "claude_proj_01HX...". Group on that field to build a timeline for each project.

```
GET /v1/compliance/activities?activity_types[]=claude_project_created&activity_types[]=claude_project_archived&activity_types[]=claude_project_deleted
```

Results are paginated; keep fetching until `has_more` is `false`.